Two prerequisites apply to a Python developer who wants to pin a Claude Managed Agents agent to one inference geography. The installed SDK must satisfy `anthropic>=0.121.0`, since the typed field needs that version. Requests must also carry the ordinary Managed Agents beta header, `managed-agents-2026-04-01`, supplied through the `betas` argument. With both in place, the typed `inference_geo` field is available on the agent's model config.

```python
import anthropic

client = anthropic.Anthropic()
agent = client.beta.agents.retrieve(agent_id, betas=["managed-agents-2026-04-01"])
print(agent.model.inference_geo)
```

Here `agent_id` holds the id of an existing agent.